The developer of a podcast-editing service has months of finished agent runs piling up. He wants to clear them out, but he would like a record of a few unusual ones for debugging later.

Claude Managed Agents (beta) keeps session history until you delete the session. Archiving a session keeps its history, so archiving does not remove anything he wants gone. Deleting is what ends the retention.

A cleanup job for his service follows this order:

1. Skip sessions whose status is `running`, because a `running` session cannot be deleted.
2. For the unusual sessions, copy their events to his own logs with the events API.
3. Delete the sessions he no longer needs.

The copy has to come before the delete. Where he prefers that Managed Agents keep holding the history, he can archive the session and leave it undeleted.